**`SKILL.md` frontmatter**

`SKILL.md`, the file at the top level of each skill directory, begins with YAML frontmatter carrying two fields, `name` and `description`. The skill's instructions come after that block. This format applies to repository skills in Claude Managed Agents (beta `managed-agents-2026-04-01`), which are discovered under `.claude/skills/` in a GitHub repository mounted on an Anthropic-hosted `anthropic_cloud` environment.

```markdown
---
name: cookbook-audit
description: Audit an Anthropic Cookbook notebook based on a rubric. Use whenever a notebook review or audit is requested.
---
# Cookbook Audit
...
```